The system prompt of a nonprofit's grant-writing tool has swollen with home-written guidance: how to lay out a budget workbook, how to assemble a Word proposal, how to build slides for donors. All of it goes out with every request, even when the user only asks a quick question.

Agent Skills address this. A skill packages task-specific instructions and files that Claude loads when they are relevant. Anthropic provides pre-built ones, including `xlsx`, `docx`, `pptx` and `pdf`, which match the formats this tool produces.

On the Messages API, the request names skills in `container` and includes the code execution tool that runs them. No beta header is needed. In Python:

```python
container={"skills": [{"type": "anthropic", "skill_id": "docx", "version": "latest"}]},
tools=[{"type": "code_execution_20260521", "name": "code_execution"}],
```

Both arguments go into `client.messages.create(...)`.